Take a Claude Managed Agents agent that reads an issue tracker through an MCP server with a credential. A wrong credential would appear only at first use, possibly partway into the task. To find out cheaply, the app first sends a single turn such as "Confirm you can reach <service> and list 1-2 items; don't start the task", checks the answer, and then sends the actual kickoff. That probe turn is the smoke test. Locked-down hosts also call for it, while an agent that depends on nothing external does not need one.